The ai-governance-legal plugin in Anthropic's claude-for-legal repository stores all matter data under one directory:

```
~/.claude/plugins/config/claude-for-legal/ai-governance-legal/
├── CLAUDE.md
└── matters/
    ├── <slug>/
    └── _archived/
        └── <slug>/
```

`CLAUDE.md` is the practice-level practice profile. Each matter has its own folder at `matters/<slug>/`, where the slug is the matter's identifier. Closed matters sit in `matters/_archived/<slug>/`, where they are readable but not active.